"No human at Anthropic viewed our covered content" and "no automated system processed our content" are different claims, and an absence of access events supports only the first. Classifiers and other automated safety systems can handle Claude API prompts and responses without producing an `anthropic_access` activity. This is the correct reading of an empty Access Transparency feed, the record of human access delivered through the Compliance API.